A freelance web developer has Claude reviewing changes in CI, but his client wants the review to appear on the pull request, and only when the run worked.

The PR code review example in the README of the Claude Code Base Action (`anthropics/claude-code-base-action`) adds a follow-up step after the Claude step, whose id is `code-review`:

```yaml
- name: Extract and Comment PR Review
  if: steps.code-review.outputs.conclusion == 'success'
  uses: actions/github-script@v7
  with:
    github-token: ${{ secrets.GITHUB_TOKEN }}
    script: |
      const fs = require('fs');
      const executionFile = '${{ steps.code-review.outputs.execution_file }}';
      const executionLog = JSON.parse(fs.readFileSync(executionFile, 'utf8'));
```

The `if` condition checks `conclusion`, the action's execution status, so the step runs only on `'success'`. The script parses the JSON log found at the `execution_file` path. It goes on to extract the review text and post it as a PR comment with `github.rest.issues.createComment`, using `secrets.GITHUB_TOKEN`.